Measurable time savings, custom skills being built and scheduled, and pull from teams not yet involved are the results Anthropic expects in the second and third months of a Claude Cowork rollout. During those months, two or three teams of early adopters, known as champions, put Claude Cowork on real workflows, check in every week, are assessed against clear criteria and show their wins to neighboring teams. "Deploying Claude across your organization" names this stage Pilot.